A QA tester on a Mac has Claude Code operate a desktop application through computer use. Her test steps include pressing Control and Space together. After she updates, that step is refused, and she wants to know whether her setup is broken.

The refusal is a documented change in Claude Code 2.1.323. On macOS, computer use now refuses key chords, meaning combinations of keys held together, that hold Space with Control or with Option. Control plus Space and Option plus Space both fall under the rule. The release also extended refusals to more system shortcuts that need the user's grant.

She should review her test steps for chords that combine Space with either modifier, and expect that other system shortcuts requiring her grant may be refused too. The changelog describes this change for macOS.